**Q: How do I start the customer support exercise in Anthropic's Agent SDK workshop, and where are the agent's instructions?**

In Anthropic's agent-sdk-workshop repository, you launch the customer-support breakout with this command:

```
./workshop breakout customer-support
```

The support agent's starting system prompt is the `SYSTEM_PROMPT` defined in the Python file `config.py`. That prompt tells the agent to look up the customer, search the knowledge base, and add a note explaining its reasoning when a ticket requires account changes, refunds, or engineering work. The default task is ticket T-1047. Ticket T-1050, a refund request for a supposedly duplicate charge, is the edge case, and it's worth running both with the starting prompt and with a stripped-down one for comparison.